Two pieces of a compacted Claude conversation can each get a prompt caching breakpoint: the system prompt and the generated summary. Marking the end of the system prompt gives it a cache entry independent of the conversation, while marking the summary's `compaction` block in the `assistant` message caches the summary text. This applies to threshold compaction, the Messages API beta enabled by `compact-2026-01-12`, and both spots take the same field:

```json
"cache_control": { "type": "ephemeral" }
```